**An AI model found the bug and drafted most of my write-up. Maintainers seem tired of AI-generated reports, so wouldn't it be smarter to keep quiet about that?**

No. Anthropic's article "Preparing your security program for AI-accelerated offense" advises disclosing AI involvement upfront: if a model found the bug or drafted the vulnerability report, say so in the first line. Anthropic's reasoning is that maintainers will find out anyway, and concealing the model's role costs more credibility than disclosing it. You're right that many maintainers have started ignoring reports that look AI-generated, as Anthropic also notes. Its guidance answers that problem with quality: send a report only when a human has verified it and will put their name on it.